Each tabletop campaign in a role-playing companion app gets its own notebook of what the narrator agent remembers. A campaign opens, runs for months and is eventually shelved, and the developer wants the app to shelve notebooks without being able to destroy them. On Claude Platform on AWS, such a notebook is a Claude Managed Agents memory store, and six IAM actions govern it:

```text
POST   /v1/memory_stores               CreateMemoryStore
GET    /v1/memory_stores               ListMemoryStores
GET    /v1/memory_stores/{id}          GetMemoryStore
POST   /v1/memory_stores/{id}          UpdateMemoryStore
POST   /v1/memory_stores/{id}/archive  ArchiveMemoryStore
DELETE /v1/memory_stores/{id}          DeleteMemoryStore
```

Because archiving and deleting map to different actions, the app's policy can include `aws-external-anthropic:ArchiveMemoryStore` and omit `aws-external-anthropic:DeleteMemoryStore`. In CloudTrail, all memory store routes are recorded as Data events.